Sessions that are re-opened on a Claude Code self-hosted runner but have nothing to run can be released earlier as of version 2.1.337. The runner lets such a session go at the time given by `--release-idle-session-min` whenever that comes sooner. Operators who want to know how many sessions are in this state can read the count from the `ready_idle_sessions` metric.